# Review: team notes for running Claude Code workflows

A teammate drafted these notes for starting dynamic workflows, the Claude-written scripts that orchestrate many subagents. Ultracode is the Claude Code setting that makes Claude plan such workflows automatically, and `ultracode` is also a prompt keyword that requests one.

```text
# A. Scripted audit
claude -p "ultracode: audit every API endpoint under src/routes/ for missing auth checks"

# B. Start with ultracode on; effort level is unaffected
claude --effort ultracode

# C. Mid-session: open /effort and press Tab

# D. Turn it off (any version)
/effort ultracode off
```

**Item A: the keyword won't start a workflow.** It works only in prompts a person types: at the interactive prompt, in an IDE extension panel, in a Remote Control client, or in an Agent SDK application that stamps keyboard input's `origin` as `{ kind: "human" }`. A `-p` prompt is excluded. So are scheduled task prompts, unstamped Agent SDK prompts, and webhook payloads or pull request comments relayed into the conversation. Type this prompt interactively.

**Item B: the comment is wrong.** Launching with `claude --effort ultracode` turns ultracode on and also sets the effort level to `xhigh`.

**Item C: a step is missing.** `Tab` flips the **Ultracode** toggle on the `/effort` slider, and `Enter` applies it. Add that the toggle is offered only when ultracode is available.

**Item D: remove "any version".** Before Claude Code v2.1.284, `/effort ultracode off` failed with `Invalid argument`, and `/effort ultracode` set the session to `xhigh`.

**Missing prerequisite.** Workflows are available on all paid plans, with Anthropic API access, and on Amazon Bedrock, Google Cloud's Agent Platform, and Microsoft Foundry. Teammates on Pro must turn on the Dynamic workflows row in `/config`.